**"Reconnect" or "Connect": which button should a customer see?**

*We'd like returning customers to get different wording from first-timers. Can the Claude user profiles API tell them apart?*

It can. With Claude Platform OAuth linked billing (beta), call `GET /v1/user_profiles/{id}` with your app's client ID in `oauth_app_id` and read `connection_status.type`. Two of its values mean that no connection to your app is active, and they differ by history:

- `disconnected`: the profile was linked and its connections have ended. The Claude Console labels it **Unlinked**.
- `not_connected`: the profile has never been linked to your app. The Claude Console labels it **Not linked**.

Show "Reconnect" for `disconnected` and "Connect" for `not_connected`. The third value, `connected` (**Linked**), means that a connection is active.